# Errata: corrections to a team wiki entry on Claude web search

A review of a team's wiki entry about Claude's web search tool found five errors. Several involve dynamic filtering, the feature of `web_search_20260209` and later versions in which Claude runs code to filter search results before they reach the context window.

**Wiki said:** "Use `web_search_20260209` on Microsoft Foundry (hosted on Azure)."
**Correction:** That platform supports only `web_search_20250305`, the basic tool with no dynamic filtering. Claude Models on Google Cloud (Google managed) has the same limit.

**Wiki said:** "All versions share the same data handling status, and filtering cannot be disabled."
**Correction:** By default, `web_search_20260209` and later are not eligible for Legacy ZDR, EFS ZDR or HIPAA readiness (ZDR means zero data retention). Their use of dynamic filtering is the reason. Setting `"allowed_callers": ["direct"]` on the tool turns the filtering off.

**Wiki said:** "In Managed Agents, enable web search as a separate step and cap it with `max_uses`."
**Correction:** Web search is active once the agent toolset is added. Managed Agents does not offer `max_uses`, `citations` or `cache_control` for it. Domain lists and `user_location` are available, on the toolset's `web_search` entry.

**Wiki said:** "Searches are cheaper and unrestricted in the Message Batches API."
**Correction:** They are priced the same as searches in regular Messages API requests. The Batches API also throttles each organization's web search requests to protect shared capacity, so large, search-heavy batches might finish later.

**Wiki said:** "The web search rate limit is hidden and fixed."
**Correction:** The Claude Console displays it on the Rate limits page (https://platform.claude.com/spending/rate-limits). A request for a higher limit goes to sales from that page.